Two developers can run identical Go code against the Claude API while holding credentials in different ways: one has set `ANTHROPIC_AUTH_TOKEN`, and the other relies on an `ant auth login` profile. A third could use `ANTHROPIC_API_KEY`. All three arrangements are covered by environment-based credential resolution, which the Go SDK performs when `anthropic.NewClient` is called with nothing between the parentheses:

```go
client := anthropic.NewClient()
```